**I spotted `clear_at` and `thinking.display: "updates"` in a coworker's branch and had never seen either. Which model brought those in?**

Claude Fable 5.1 (`claude-fable-5-1`) added both on top of Claude Fable 5's API surface. `clear_at` belongs to turn-scoped system messages, and `thinking.display: "updates"` delivers progress updates. The same release added two more features: `effort` set per message, and content provenance.

Claude Fable 5.1 is now the previous Fable. It is still served and selectable by id, and it has no Priority Tier. If the branch is the start of something new, `claude-fable-5-2` is the preferred model, and it keeps Claude Fable 5.1's API surface apart from four breaking changes.